# Configuration review: Allowed hosts on a Claude Tag AWS connection

An admin has connected an AWS role through Claude Tag's federated agent access. Claude needs an S3 bucket, ECR, the IP ranges page, and an OpenSearch domain. The connection's **Allowed hosts** field holds one entry:

```
*.amazonaws.com
```

**Comment 1: the wildcard covers public pages.** `ip-ranges.amazonaws.com`, `awscli.amazonaws.com`, and `checkip.amazonaws.com` take no AWS credential. Agent Proxy, the component that signs Claude's requests with the role's credentials, can't sign requests to them, so they fail with `injection failed` whenever **Allowed hosts** covers them. The reason can say that the hostname has no region, even though the public page is the cause. Open the **Edit connection** dialog and list only the service hosts Claude needs:

```
my-bucket.s3.us-east-1.amazonaws.com
api.ecr.us-east-1.amazonaws.com
```

Should Claude then say that `ip-ranges.amazonaws.com` isn't allowed, add it as an allowed domain.

**Comment 2: Claude should call regional endpoints.** Both hosts above put `us-east-1` immediately before `amazonaws.com`. Agent Proxy reads the service and the signing region from the hostname and needs the region in that position, except for certain services that it signs with no region. The general shape is `service.region.amazonaws.com`, and S3 also accepts `bucket.s3.region.amazonaws.com`. After narrowing the list, confirm that every regional host Claude uses appears in it.

**Comment 3: the OpenSearch domain can't be reached this way.** Its endpoint exists only with the region ahead of the service name. A host of that form is unreachable through a federated connection, and adding it to **Allowed hosts** doesn't change that. Contact Anthropic and give the hostname.